**Getting Claude to answer in a team's own terms**

When a team wants Claude's replies to reflect its goals, vocabulary and background without re-uploading the same files for each conversation, the relevant documents can be uploaded once to a Claude project. From then on, every chat started inside that project takes those documents into account automatically, together with whatever the user types. These uploaded documents are called project knowledge.